**Why a 2,000-line skill file causes trouble**

Putting all of a skill's instructions, references and examples into one 2,000-line file makes it hard to maintain and uses up a large share of the context window. The space matters because Agent Skills in Claude Code draw on the same context window as the conversation itself. Upon activating a skill, Claude brings the contents of one file into that window, and that file is the skill's SKILL.md.